**Q: I'm writing an internal runbook for Claude in Microsoft Foundry. Does the very first deployment differ from later ones?**

Yes, it has one additional step. In the new Foundry portal, after you start the deployment from the model card, the first Claude deployment asks you to do three things:

1. Review the Azure Marketplace terms.
2. Select an industry.
3. Select **Agree and Proceed**.

That last click does two jobs: it accepts the terms, and it subscribes you to the Azure Marketplace offer. Claude usage in Microsoft Foundry is paid for through the Azure Marketplace. In your runbook, put this step ahead of configuring the deployment name, model version, and region scope.